For a week, the maintainer of a telecom's network-runbook assistant has assumed she lacks some permission. In the Claude Console she can't select the safeguards card for the workspace her assistant has always used. Her organization has a Legacy Zero Data Retention (ZDR) arrangement with Anthropic, and the workspace shows **Legacy ZDR**.

That arrangement explains the symptom. On Claude Models on Google Cloud (Anthropic managed), the Claude Console doesn't let anyone select the **Enterprise Frontier Safeguards** card for an existing workspace on Legacy ZDR. Enterprise Frontier Safeguards (EFS, in beta) needs a new workspace in this case. She creates one, selects the **Enterprise Frontier Safeguards** card during creation, and sends the assistant's traffic there.

One further check applies: a company with both Legacy ZDR and a Business Associate Agreement (BAA) with Anthropic should use EFS in a new organization.